**Q: How do I trial a new IdP on our real domain without putting it on the Claude login screen?**

Use split domains together with the "Hidden at sign-in" option. Split domains let one verified domain sign in through more than one identity provider, and they're in beta for parent organizations enrolled in centralized management, on Enterprise plans and Claude Platform.

Set the new identity provider to "Hidden at sign-in" and add it to the domain, for example northwind.com, alongside the current one. Hiding it keeps it off every sign-in page. Test sign-in from its tile in your identity provider's app dashboard. When you're ready to roll it out, show the new identity provider on the sign-in page and remove the old one.